The template of the status-report skill, part of Anthropic's Operations plugin, defines its first two headings tightly. The Executive Summary is a 3-4 sentence overview of what is on track, what needs attention and the key wins. The Overall Status is one of three values: green for On Track, yellow for At Risk, or red for Off Track.

```markdown
### Executive Summary
[3-4 sentence overview — what's on track, what needs attention, key wins]

### Overall Status: 🟢 On Track / 🟡 At Risk / 🔴 Off Track
```